**How BM25 ranks documents for a rare term**

BM25, a lexical search algorithm that matches exact terms, identifies "INC-2023-Q4-011" as a rare and important term. It ranks documents containing that ID much higher than documents that share only common words with the query. In Anthropic's Claude with Google Cloud's Vertex AI course, the query that failed under meaning-based semantic search alone gives much better results through BM25, which prioritizes the sections containing the search terms.